"NOT CONFIGURED — flag each sweep until resolved" is the entry a regime receives when it is in a team's regulatory footprint but no sector-specific notice has been set up for it. A regime that does have a notice is listed with the notice's path and last-updated date instead. Both kinds of entry appear under the heading "Sectoral notice coverage" in the sweep output, so an unconfigured notice recurs as a standing gap each time rather than being reported once. The policy-monitor skill of the privacy-legal plugin, in Anthropic's claude-for-legal GitHub repository, sets this requirement for Claude.